**Decision guide: does the filing gate apply?**

Update mode in the entity-compliance skill, part of the corporate-legal plugin in anthropics/claude-for-legal, contains a consequential-action gate, a checkpoint that requires explicit confirmation before a filing is directed or recorded.

**Is the request only a read?** Tracker reads, deadline reports and "what's due soon" output pass without the gate.

**Is Claude about to direct or confirm a filing?** Then the skill has it read `## Who's using this` in `~/.claude/plugins/config/claude-for-legal/corporate-legal/CLAUDE.md`.

**Is the role Non-lawyer?** Claude asks whether the filing has been reviewed with an attorney or a qualified registered agent. The skill gives its reason: filing a Statement of Information, annual report or franchise tax return with a Secretary of State is a formal representation from the entity, carries fees, and can lead to loss of good standing or franchise-tax defaults if missed or incorrect.

**Was the answer an explicit yes?** Claude proceeds to record the filing. Without that yes, no new `last_filed` date is written.

**Was the answer no?** Claude supplies a brief to take to an attorney. It covers the entity, jurisdiction, filing type and due date; the tracker's record of the last filing; open questions about officer/director accuracy and any change of registered agent or principal office; the risks; and questions to ask, including who should sign.

**Does the user lack a lawyer?** The skill points to the professional regulator for a referral service: the state bar in the US, the SRA or Bar Standards Board in England & Wales, the Law Society in Scotland, Northern Ireland, Ireland, Canada or Australia, or the local equivalent.